Reclaim.ai supports what its Claude marketplace listing calls complex workflows, and the listing gives three examples. The first is finding time to meet with coworkers. The second is resolving conflicts on the user's calendar. The third is helping the user block out time to get work done. These are offered as examples of the scheduling work Reclaim.ai supports in Claude.